`exp` is a claim inside the token, and `expires_in` is a field in the OAuth token endpoint's reply. A self-hosted Claude Managed Agents server using the `oauth_exchange` supplier needs one of them in order to store a short-lived model gateway token. When both are absent, the token is still sent to the gateway, but it isn't stored, and each model call triggers a request for another token.